**When a firewall blocks Claude Science remote control**

A firewall can stop remote control, the one-command HTTPS method for attaching a server, lab machine, or cluster to Claude Science. There is an alternative, which also fits people who already use it to reach their machines. It comes with two conditions: Claude's shell commands run as your user, unsandboxed, and your computer must remain awake with the Claude desktop app open while the work proceeds. That alternative is connecting over SSH from the desktop app.